**The `archive` method on `vaults()` (Java, beta)**

`archive` is the method on `client.beta().vaults()` that archives a vault in Claude Managed Agents. Vaults are the objects that hold credentials for MCP servers and get attached to sessions. In the Anthropic Java SDK the call is one line with the vault's ID as its argument, the `vlt_`-prefixed value returned by `id()` on the vault object.

```java
client.beta().vaults().archive(vault.id());
```